**I heard that marketplaces we push through managed settings will start updating themselves, but not yet. Is that accurate, and can we keep one from doing it?**

You heard correctly. The Claude Code 2.1.331 changelog announced the change for a future release, arriving on or after November 30, 2026. At that point, plugin marketplaces listed in managed `extraKnownMarketplaces` will auto-update by default. Version 2.1.331 carried the announcement only, and the new default comes later.

Opting out works one marketplace at a time. Add this to the entry of each marketplace you want excluded:

```json
"autoUpdate": false
```